Leila runs a Model Context Protocol (MCP) server for a bookkeeping product, and customers complain about logging in too often. Her idea is to have the server's 401 response tell every client to ask for long-lived access, by adding `offline_access` to the scopes it demands.

MCP SEP-2207 (OIDC-Flavored Refresh Token Guidance, created 2026-02-04, Final) considered mandating `offline_access` in resource responses and rejected it, because it misrepresents the resource's requirements and creates an anti-pattern. The scope, which lets a client explicitly request a refresh token, is a matter between the client and the Authorization Server. A resource never requires refresh tokens.

Leila's server therefore SHOULD NOT put `offline_access` in the `scope` parameter of `WWW-Authenticate` headers or in `scopes_supported` in Protected Resource Metadata. Clients MAY add it themselves when the Authorization Server's metadata lists it. Post-finalization changes appear in the current MCP specification.